A dynamic workflow in Claude Code can be started in two ways. The first is to ask Claude to create one directly, for example by writing "Create a workflow". The second is to switch on `ultracode`, a setting specific to Claude Code. For the best experience with dynamic workflows, Anthropic recommends turning on auto mode.